**`--capacity 1` and untracked files**

`--capacity 1` makes a runner in a Claude Code self-hosted environment reuse its clone by fetching the requested ref and resetting hard to it. That reset doesn't clear untracked files. When the runner keeps the clone, untracked files from earlier sessions of the locked owner, the owner whose sessions that runner serves, are still in the clone afterward. Self-hosted environments run cloud sessions on runners inside your network and are in public beta on Team and Enterprise plans.